**Q: One careful design from Claude Design, or a pile of variations?**

Anthropic product designer Nate Parrott recommends the pile. His advice, from a July 24, 2026 article on Claude Design, is to ask for ten options and then remix them. He expects that most of the ten won't be good and says that's fine, because one or two will be. You then combine the parts you liked in a follow-up prompt. His example reads: "I like option B and a little of option D. Give me five riffs that smoosh those together." This matches how he describes the product generally: Claude creates options and starting points, and you choose what's good on its own or as a combination of versions.